**Questions about credentials, betas and platforms for `drop_block_probe.py`**

`drop_block_probe.py` is a Python probe for preserved thinking, the mechanism on models such as Claude Fable 5.2 and Claude Haiku 5.5 that ties each `thinking` block to the conversation before it. The probe replays requests and reports which blocks the API drops.

**Which environment variables does it read?**
Two are accepted. `ANTHROPIC_API_KEY` becomes the `x-api-key` header, and `ANTHROPIC_AUTH_TOKEN` becomes a bearer token. Requests go to `/v1/messages`.

**I exported a test key, yet the run used a different credential. Why?**
Check whether `ANTHROPIC_AUTH_TOKEN` is also set. With both variables present, the probe transmits only the token and leaves the key unsent.

**Must I pass the binding-controls beta myself?**
No. `thinking-binding-controls-2026-08-01` is included in every request that the probe makes.

**When is `--beta` needed?**
Use `--beta <value>` for any additional beta that your production requests carry. On the Claude API the bare command is enough.

**Our traffic runs on Amazon Bedrock. Can the probe replay those captures?**
It cannot. The probe is first-party only, so captures from Amazon Bedrock or Google Cloud Vertex AI are outside its reach.

**What replaces it on those two platforms?**
Send the requests with the account's own client and inspect `input_transformations` in each response. That array holds the entries for thinking blocks that were dropped. Platforms that offer these betas use the same names but accept them differently, so confirm with the platform's own documentation how the beta value is passed.